**Q: In Python I call `runner.generate_tool_call_response()` to see tool output. What's the matching method on the Ruby runner?**

Ruby has no such hook: nothing on the Claude API Ruby SDK's tool runner (beta, the helper that automates the tool-call loop) returns tool results. You read them from the runner's parameters. When `runner.next_message` returns, that turn's tools have already executed, and their results sit in a user-role message at the end of `runner.params[:messages]`.

```ruby
message = runner.next_message
tool_results = runner.params[:messages].last
```

At this moment the results have not yet reached Claude, because the following request is what sends them. Do your checking between one `next_message` call and the next.